**Does Create Action URL return the updated user profile?**

*I expected my call to `action_urls` on the Claude API to return the user profile object. My code tries to parse it that way. What type does it really return?*

It returns a `BetaUserProfileActionURL` object, not the profile. In the Claude API's beta user profiles API, Create Action URL (`POST /v1/user_profiles/{user_profile_id}/action_urls`) responds with a URL to give to the person who takes the requested action. With the action `{"type": "enroll_end_user"}`, that person is the end user the profile represents, who enrolls in a program.

Change your parsing to read the link from the object's `url` field, then hand that link to the end customer. In a successful response, the object's `type` is `"user_profile_action_url"`.